A member object in the `data` array of the Claude Compliance API's List organization users response has five fields. `id` is the user's tagged ID, `created_at` is the account creation timestamp, `email` is the current email address, `full_name` is the current full name, and `organization_role` is the built-in role in the organization.

```json
{
  "id": "user_01WxYzAbCdEfGhJkMnPqRsTu",
  "created_at": "2025-03-12T18:22:41.123456Z",
  "email": "jane.doe@example.com",
  "full_name": "Jane Doe",
  "organization_role": "admin"
}
```